Imagine that two agents are still paused on the day you plan to remove risk detection from a self-hosted Claude Managed Agents server. If you want them to run again, resume them now, since the console can't do so once the feature is off on the server. Clicking **Turn off risk detection** in the console stops the checks. The server-level switch is in the settings file, where you put `serve: false` under `risk_detection` and then apply the change. With Docker Compose, a `CMA_RISK_DETECTION__SERVE` line in `.env` overrides that file and must be deleted.